**Q: I want to show the CopilotKit finance assistant demo to a few friends. If I deploy it as is, their messages get billed to me, correct?**

Correct. The deployed runtime endpoint of this Claude Managed Agents quickstart has no auth, and every message spends your API credits. Before you share it, the README advises one of three measures: set `ALLOWED_ORIGINS`, keep the URL private, or put auth in front of it.

`ALLOWED_ORIGINS` is a server environment variable that takes a comma-separated list of CORS origins, meaning the web origins permitted to call the server from a browser. Its default is to allow all origins, so it restricts nothing until you set it.